**Hundreds of users a day will each get their own session in our app. How many Claude Managed Agents agents does that take?**

One agent can serve them all, as long as they share the same configuration. An agent in Managed Agents is persistent, reusable and versioned. Call `client.beta.agents.create` once, save the ID that it returns, and pass that ID to every later `client.beta.sessions.create` call:

```typescript
// storedAgentId and storedEnvironmentId were saved during setup
const session = await client.beta.sessions.create({
  agent: storedAgentId,
  environment_id: storedEnvironmentId,
});
```

The number of sessions grows with your traffic, while the agent stays the same object. Keep `agents.create` out of the request path of your TypeScript service: creating a fresh agent for each request is the pattern to avoid, and in production the create call belongs in setup.